**Q: This guard in my Claude date tool looks like dead code. Would Claude ever pass an empty format? Why keep it?**

```python
from datetime import datetime

def get_current_datetime(date_format="%Y-%m-%d %H:%M:%S"):
    if not date_format:
        raise ValueError("date_format cannot be empty")
    return datetime.now().strftime(date_format)
```

The line `if not date_format:` ensures that this Python tool function, which Claude calls to get the current date and time, never tries to format a date with an empty string. Your instinct is partly right: the Claude Academy course on Claude with Google Cloud's Vertex AI says that Claude rarely makes this mistake. Rarely isn't never, though. When it does happen, Claude sees the exact message "date_format cannot be empty", which helps it understand what went wrong and how to fix it, so it can try again with a corrected parameter.